**I've read the whole plan for a Claude Tag channel destroy. Anything else to look at?**

Our rule is that a reviewed `terraform plan` is enough, and this one lists only the settings I expected.

**Answer:** The plan isn't the full picture here. Open the channel in claude.ai before you destroy the `anthropic_beta_claude_tag_slack_channel` resource. Removing a Slack channel from Claude Tag also deletes configuration that Terraform doesn't show, and the channel's list of plugins is one example. Since a removal can't be undone, do this check while the resource block still exists: after the apply that sets `deletion_protection = false`, and before the apply that destroys the resource. Export any transcripts that you must keep at the same stage. The Claude Tag API is in beta and available only to Claude Enterprise organizations.